**I'm an Owner in Claude Enterprise adding a connector for an MCP server behind an MCP tunnel. I switched on Tunnel OAuth configuration and the form jumped to "Your own OAuth client". Did I break something?**

Nothing is broken. The form selects **Your own OAuth client** whenever an Owner turns on **Tunnel OAuth configuration**, the connector setting that holds the OAuth endpoint URLs so the metadata documents can stay unchanged.

With this setting you have two client options: dynamic client registration, or an OAuth client that you registered yourself with the authorization server. The automatic selection corresponds to the second. If you go that way, register the client with the callback URL `https://claude.ai/api/mcp/auth_callback` and record its client ID.